Claude.ai is presented in Anthropic's article "Build responsive web layouts" (October 10, 2025) as a browser-based interface for responsive design work. A developer pastes layout requirements and receives complete responsive HTML/CSS with proper viewport configuration and media queries. It is accessible from any browser and requires no installation. The article describes it as good for learning responsive patterns and for generating boilerplate.